**Do extra tools nest inside the computer toolset entry?**

*Since `computer_toolset_20260801` is a bundle of actions, I guessed that my own `lookup_order` tool gets registered in its `configs`.*

It doesn't. `configs` holds settings for the toolset's own members, keyed by member name. To give a computer use agent more abilities on the Claude API, add each tool as another item in the same `tools` array that holds the toolset entry. Your custom `lookup_order` definition goes there, and so do the bash tool and the text editor tool if you want them.

Mind the names when you do this. The request can't include another tool called `computer`. A custom tool may share a name with a member, so identify computer actions by `"toolset_name": "computer"` on the `tool_use` block.